A production assistant has a folder of material for an upcoming virtual summit, and the studio's developer needs to know which calls send it to Zoom and whether something can be sent in pieces. The Files tag of the Zoom Events API has three operations, and every one of them uses POST. The Events reference in the partner-built Zoom plugin, kept in Anthropic's knowledge-work-plugins repository, gives these paths:

```
POST /zoom_events/files
POST /zoom_events/files/multipart
POST /zoom_events/files/multipart/upload
```

The first, `uploadEventFile`, uploads an events file. The second, `uploadMultipartEventFile`, uploads events multipart files. The third initiates and completes the multipart file upload. None of the three paths contains an `{eventId}`, since they sit directly under `/zoom_events/files`. The developer appends them to the base URL `https://api.zoom.us/v2` and checks each operation's scopes on the Zoom API Hub first.